An online travel agency calls several Claude models from one workspace. The developer wants only the itinerary planner's traffic written to company-owned storage and looks for a switch next to each model. On Claude Platform there is none.

Enterprise Frontier Safeguards (EFS), the beta Zero Data Retention offering that writes Sealed Safety Data to customer-owned storage, operates at the workspace level. Once it's enabled, it applies to every request to every model in that workspace, including models that don't require data retention. A single workspace can't have EFS for some models and skip it for others.

Splitting the traffic takes separate workspaces. The agency enables EFS on one workspace for the itinerary planner, leaves the remaining features in another, and has each service choose its workspace by API key or workspace ID.